Running Claude Code locally, in Claude Desktop, your terminal, or your IDE, is the right choice when you are actively developing and have uncommitted work in your local repository. A local session keeps everything in one place. You can iterate quickly on your changes with no need to commit or push work that isn't ready, whereas a cloud session works with code from your GitHub repositories on cloud infrastructure.